**Thirty days to update a pinned fingerprint**

At least 30 days of notice precede a planned change of the key that signs the Access Transparency transparency log (beta). If your custom verifier pins fingerprints, use that time to add the new fingerprint and its switch date, as both are needed before the switch. A verifier that keeps a local key set instead refreshes it when a signature turns up with an unknown key hash. Anthropic gives the announcement and the date in its published key fingerprints.